**Question: Does it matter how my agent loop reports a refusal to the model?**

When one step comes back with `stop_reason: "refusal"`, my harness writes a quick line of its own into the conversation, tells Claude Opus 5.6 that the step was declined, and moves on. Any side effects?

**Answer:** One is worth knowing about. If your application tells Claude Opus 5.6 about a refusal and continues, the model might dispute it and say that the refusal looks mistaken. The phrasing of your message affects how often this happens. Anthropic provides suggested wording for describing a refusal, and using it in place of your improvised line reduces such remarks. It's a reduction, so the model may still comment on a refusal occasionally.